The plugin-structure skill's README, in the plugin-dev toolkit for Claude Code, gives five steps for updating the skill:

1. Keep SKILL.md lean and focused on core concepts.
2. Move detailed information to references/.
3. Add new examples/ for common patterns.
4. Update the version in the SKILL.md frontmatter.
5. Ensure all documentation uses imperative/infinitive form.